**Q: My manager asked me to write up a control test and called it a "workpaper." What has to be in one?**

A workpaper is the document that records a control test. The audit-support skill in Anthropic's finance plugin says that every SOX control test should be documented in five parts. Control identification states which control was tested. Test design sets out what the test aims to determine and how. Test execution records the sample and the results. The conclusion gives the overall assessment and its basis. Sign-off closes the workpaper with two entries: the tester's name and date, and the reviewer's name and date. The skill assists with these workflows without providing audit or legal advice, and it says that qualified financial professionals should review all testing workpapers.